# Forum thread: C# backend, TypeScript worker, and Claude API version 2026-10-21

**Original post.** We are leaving Claude API version `2023-06-01`. Our C# backend uses `Anthropic` with `Anthropic.Foundry`, and our TypeScript worker uses `@anthropic-ai/sdk` with `@anthropic-ai/vertex-sdk`. I raised the two core packages. Can the add-on packages wait a sprint?

**Reply 1.** Not on the C# side. An old `Anthropic.Foundry` installs next to `Anthropic` 13.0.0, but it can fail at run time. Take it to 1.0.0, which needs `Anthropic` 13.0.0, in the same upgrade. That advice also covers `Anthropic.Bedrock`, `Anthropic.Vertex`, `Anthropic.Aws`, `Anthropic.GoogleCloud` and `Anthropic.Mcp`.

**Reply 2.** TypeScript has a different symptom. Your earlier `@anthropic-ai/vertex-sdk` needs a core SDK below 1, so the package manager installs an extra, older `@anthropic-ai/sdk` just for it. Move it to v1, which needs core v1, alongside the core upgrade. `@anthropic-ai/bedrock-sdk`, `@anthropic-ai/foundry-sdk`, `@anthropic-ai/aws-sdk` and `@anthropic-ai/google-cloud-sdk` behave the same way.

**Original poster.** Other teams here use other languages. Which core versions do they need?

**Reply 1.** `2026-10-21` starts at 1.0.0 for TypeScript `@anthropic-ai/sdk` and PHP `anthropic-ai/sdk`. It starts at 2.0.0 for Python `anthropic`, the Ruby `anthropic` gem, the Go SDK and the `ant` CLI. Java needs `com.anthropic:anthropic-java` 3.0.0, and C# needs `Anthropic` 13.0.0. Anyone calling a Claude model numbered 4.6 or lower on Amazon Bedrock stays on their present SDK version, because Bedrock has the new API version only for Claude 4.7 and later models.

**Reply 3.** For the code changes themselves, Anthropic calls `/claude-api api-version` the easiest way to upgrade from `2023-06-01` to `2026-10-21`.